**Q: Am I right that a Claude Code skill can carry its own shell script and have Claude run it?**

You are. The create-migration example in the claude-automation-recommender skills reference bundles `scripts/validate-migration.sh` beside this `SKILL.md`:

```yaml
---
name: create-migration
description: Create a database migration file
disable-model-invocation: true
allowed-tools: Read, Write, Bash
---

Create a migration for: $ARGUMENTS

1. Generate migration file in `migrations/` with timestamp prefix
2. Include up and down functions
3. Run validation: `bash ~/.claude/skills/create-migration/scripts/validate-migration.sh`
4. Report any issues found
```

The script calls Prisma's validator:

```bash
#!/bin/bash
# Validate migration syntax
npx prisma validate 2>&1 || echo "Validation failed"
```

Because of `disable-model-invocation: true`, only the user can invoke the skill, and `allowed-tools` restricts it to Read, Write and Bash. Claude is told to generate a timestamp-prefixed migration file in `migrations/` with up and down functions, run the script and report any issues found.